The AI Contribution Policy of the Model Context Protocol (MCP) project prohibits posting AI-generated comments or replies in public issues, pull requests (PRs) or discussions, whether or not AI use is disclosed. The project is looking for good, high-signal feedback, not someone pointing an agent at a PR and asking for a response. Enforcement is stated directly: drive-by AI-generated comments will be deleted, and the people who post them will be banned.